What can a developer change when users wait too long for Claude's answers? The request can go to a faster model, for example Claude Haiku 5.5. The prompt and the expected answer can contain fewer tokens, leaving less to process and generate. The answer can also be delivered while it is still being written, so that users see output in real time. On the Claude API, these are the three main latency reduction methods: choosing the right model, optimizing prompt and output length, and streaming responses.